To move to a paid subscription from within Claude for iOS, begin at the side menu and work inward. The gear at the bottom left (or the user's initials or photo in its place) leads to Settings. There, "Upgrade" on the "Get more Claude" card comes next, followed by "Get Pro plan." Payment instructions then finish the in-app purchase. That sequence is how a user signs up for Claude Pro in the iOS app.